"Claude on Google Cloud", a Claude Academy course, has four prerequisites. Two concern skills: proficiency in Python programming and basic knowledge of handling JSON data. The other two concern access: a Google Cloud account with Agent Platform access, and a Claude API key held alongside that account. The key is required because the project in the course's Model Context Protocol section calls the Claude API directly.